`tool_addition` is a block type in the Claude beta Messages API that acts as a mid-conversation directive to make a tool available. The tool is offered to the model from that point in the conversation onward. The block has `type: "tool_addition"` and a `tool` field, which is a reference to a tool or MCP (Model Context Protocol) toolset declared in the request's `tools`. The `inline-tools-2026-09-15` beta permits further forms of `tool`.

```json
{
  "type": "tool_addition",
  "tool": {"type": "tool_reference", "name": "get_weather"}
}
```